A migration calendar that treats June 9, 2027 as a fixed shutdown day would misread Anthropic's wording, because the commitment is that retirement happens "not sooner than" that date. The model covered by this commitment came out on June 9, 2026 and remains callable today under the label "Active (legacy)". It is Claude Fable 5, whose ID on the Claude API is `claude-fable-5`.